**Closing the maintenance window**

An upgrade of self-hosted Claude Managed Agents takes the server offline while releases are switched, so it happens inside a maintenance window during which clients send no messages. Deciding when that window ends takes one practical test, the same on Kubernetes and on Docker Compose: start a session and ask the agent to run a command.

On Kubernetes, the test comes after two Helm upgrades. The server chart, `kubernetes/server/chart`, goes first, migrating the database and starting the server. The sandbox chart, `kubernetes/chart`, follows only when the first upgrade has succeeded, and it brings back the dispatcher that manages sandboxes. An operator who reaches the server through `kubectl port-forward` restarts that command before trying a session.

A command that runs is the signal that the upgrade works. Clients can then send messages again, and the operator finishes whatever had to wait for the new release. Replacing exposed secrets is one such task.

Two outcomes count as failure: the new release doesn't start, or the agent's command doesn't run. Both lead to troubleshooting the upgrade, and rollback is reserved for a cause that can't be fixed. Rollback has a cost, because the migration, a change to the database schema, is irreversible. Returning to the old release might require restoring a backup, which discards everything written since the backup was made.

Docker Compose operators face one more hazard at this stage, whether they are tidying up or retrying. The upgrade leaves two Compose directories on disk, and both control the same stack. Running `docker compose down -v` from the old directory deletes the database as surely as running it from the new one, so `-v` stays off the command in both places.